**Q: Which matter types and confidentiality levels can I choose during intake in the corporate-legal plugin?**

When `/corporate-legal:matter-workspace new <slug>` runs its intake interview, the `matter-workspace` skill in Anthropic's claude-for-legal repository has Claude read the plugin's practice profile for typical categories. For corporate-legal it lists seven matter types: M&A buy-side, M&A sell-side, financing, board matter, entity reorg, integration project and other. Three confidentiality levels are offered, namely standard, heightened and clean-team. The skill notes that heightened prompts extra care in cross-matter settings, meaning situations that involve more than one matter.